**I assumed anything stored through the Files API is downloadable. True for self-hosted Managed Agents?**

*Users upload a draft contract and the agent produces a summary. I want download buttons for both.*

Only the summary can get a button. On a self-hosted Claude Managed Agents server, where the Files API is in preview, clients can upload files, list them, read their metadata, and delete them, but an upload can't be downloaded. If users need the draft again, keep your own copy.

Downloads cover the files that an agent writes under `/mnt/session/outputs` in its sandbox, and your server tells the agent about that directory. This relies on sandbox file copying, which starts with the Files API on Docker Compose and is turned on separately on Kubernetes.